**Rebuilding each request from a full event log**

Some Claude Fable 5.2 agents keep a complete log, thinking included, and derive the outgoing `messages` from it on every call. After a client-side compaction that retained recent turns without their thinking, the log still contains those blocks, so the derivation needs a way to know what was stripped. Under the Claude API's preserved-thinking check, which compares history as sent, each request should omit exactly the same thinking. What makes this repeatable is a recorded marker.